After a full quarter, the developer of a travel itinerary assistant built on the Claude API opens her audit export and finds no rows. She drafts a note to her team: "Nothing at Anthropic touched our prompts this quarter."

The note claims too much. Her export comes from Access Transparency, which records views of covered prompt and response content by Anthropic personnel as `anthropic_access` events in the Compliance API Activity Feed. An empty feed means that no human at Anthropic has viewed the organization's covered content. It does not mean that automated systems left the content unprocessed, because Anthropic's safety systems and classifiers operate normally without generating those events.

An accurate note would read: "No Anthropic employee views of our covered content were recorded." Since events can arrive up to 2 business days after an access, the most recent days may still fill in.